A regional freight company, one of the largest accounts at Tomasz's employer, has written to say its dispatch dashboard is down and that its director wants to speak to someone senior. Tomasz manages the support queue and must decide whether to keep the ticket on his team.

Two of the six escalation categories in the customer-escalation skill, part of Anthropic's customer-support plugin, cover this case. The Impact category calls for escalation when multiple customers are affected, a production system is down, data integrity is at risk, or there is a security concern. The Business category calls for it when a high-value customer is at risk, when a breach of the SLA (the service-level agreement) is imminent or has occurred, or when the customer is requesting executive involvement.

The outage is an Impact trigger, and the director's request is a Business trigger. Both tell Tomasz to escalate.